Hours before a demo, an engineer at an architecture firm finds that Claude can't reach the firm's relocated drawing archive. A colleague suggests turning off the address check so that traffic flows again.

The archive is a Model Context Protocol (MCP) server behind an MCP tunnel in Claude Enterprise, and the proxy logs `IP validation failed`. Disabling the check is the wrong move: IP validation should remain on. The supported fix is to allow another address range, and it applies on one condition, that the address the server's hostname resolves to is legitimate.

So the engineer first looks up the hostname, from the proxy's host or from a cluster pod on Helm. If the result is the archive's real new address, the engineer allows that range and applies the change. Otherwise, no range gets added.